Finding out which clauses of an agreement need negotiation, and whether an attorney should review it, is a job that a command in LegalZoom's Claude marketplace plugin takes on. Alongside those flags and recommendations, the user learns the agreement type and the governing jurisdiction, and gets an evaluation of key provisions including payment terms, confidentiality, IP and liability. The LegalZoom plugin's command for all of this is `/review-contract`.